A chief technology officer at a logistics company is comparing AI vendors and asks whether a provider can catch carefully planned abuse of its models without holding on to her company's data. Anthropic built Enterprise Frontier Safeguards (EFS) for business customers with that combination in mind. According to Anthropic, EFS provides state-of-the-art detection of sophisticated misuse while remaining compatible with zero data retention (ZDR). Zero data retention here means that neither Anthropic nor any cloud provider retains the enterprise's data. The two goals fit together because Anthropic's automated safety monitoring, which looks for patterns of misuse across many requests, analyzes data stored entirely on infrastructure the customer controls. The company brings its own storage for inputs and outputs, and the detection runs against that storage.